**Scoping a client library**

A freelance developer named Wen has been hired to write a thin wrapper around Anthropic's tunnel features. To estimate the job, she needs to know how many certificate-related functions the wrapper must cover.

The answer is four. The Certificates resource of Anthropic's Tunnels API offers Create Tunnel Certificate, Get Tunnel Certificate, List Tunnel Certificates and Archive Tunnel Certificate:

```
POST /v1/tunnels/{tunnel_id}/certificates
GET  /v1/tunnels/{tunnel_id}/certificates/{certificate_id}
GET  /v1/tunnels/{tunnel_id}/certificates
POST /v1/tunnels/{tunnel_id}/certificates/{certificate_id}/archive
```

Each path sits under a specific tunnel, identified by `tunnel_id`. Get and Archive also name one certificate through `certificate_id`.

Wen adds a caveat to her estimate: the Tunnels API is in research preview and may change without a deprecation period. All four operations require the `anthropic-beta: mcp-tunnels-2026-06-22` header, so she puts it in the wrapper's shared request code.